A program director at a transportation agency has started a spreadsheet of everything he thinks must happen before his analysts can use Claude. It has columns for "done," "my job," and "someone else's job," and he isn't sure the rows are in the right sequence.

As the owner of a Claude for Government organization, he can drop the spreadsheet and use the organization setup wizard. The wizard walks the owner through the remaining setup items in order, shows which ones are already done, and says when an item is waiting on someone else. Those three things match what his spreadsheet was trying to track. While setup is incomplete, he reaches the wizard from the organization admin portal by clicking **Resume setup** in the banner reading **A few steps remain before your team can use Claude**.